Getting an AWS KMS key ready for Claude's customer-managed encryption keys (CMEK) involves a few choices. A team can reuse a key it already holds in AWS KMS by replacing the key policy, or make a new key through the console or the AWS CLI. For a new key, every AWS commercial region is allowed, and the one to pick for the lowest latency is `us-east-2`.